**Which AWS gem goes in my Gemfile for Claude on Amazon Bedrock?**

*Setting up Bedrock access from Ruby. One colleague says `aws-sdk-core`, another says `aws-sdk-bedrockruntime`. Who's right?*

Either could be, depending on the Bedrock endpoint you call. The Anthropic Ruby SDK has a separate client for each path, and each client has its own gem requirement:

| Endpoint | Client | Required gem |
|---|---|---|
| `bedrock-mantle` | `Anthropic::BedrockMantleClient` | `aws-sdk-core` |
| `bedrock-runtime` (the `InvokeModel` API) | `Anthropic::BedrockClient` | `aws-sdk-bedrockruntime` |

Decide on the endpoint first. If you use the `InvokeModel` API on `bedrock-runtime`, your second colleague is right, and the class is `Anthropic::BedrockClient`. If you use `bedrock-mantle`, go with `Anthropic::BedrockMantleClient` and install `aws-sdk-core`.